Zoom's authorization code flow, used by apps that act on behalf of users, relies on two different endpoints. The zoom-oauth skill in the partner-built Zoom plugin (anthropics/knowledge-work-plugins) states the split directly: "Use `https://zoom.us/oauth/authorize` for consent, but `https://zoom.us/oauth/token` for token exchange." The first is where the user is redirected to grant permission, and the second receives the authorization code and returns tokens.